**Extracting the answer text from a Message Batches result**

Assuming the answer is in the first content block is unsafe when reading Message Batches API output: a thinking block may come ahead of the text. That warning appears in the Claude Cookbook batch example, written for the Anthropic Python SDK with `claude-sonnet-5-5` as its model. For a succeeded `result` from `client.beta.messages.batches.results(batch_id)`, a beta-namespace method, filter by block type. A `next()` call over `result.result.message.content` with the condition `b.type == "text"` returns the first text block's string.

```python
text = next(b.text for b in result.result.message.content if b.type == "text")
print(f"Content: {text[:200]}...")
```